**We only make plain, non-streamed calls. Will pausing ever affect us?**

*Our report generator waits for the whole Claude API response in one piece. My understanding is that a response can only pause partway through if it's a stream, so we can ignore that case after turning on Resumable Messages. Correct?*

No, plan for pauses. Once a request enables Resumable Messages, it can pause in either mode, streamed or not. A response that stops at `max_tokens` or the server timeout holds its complete blocks in `content`, and `stop_details.resumption` has the type `available` plus a `token` when you can resume the turn.

Resumable Messages is a beta feature, and its beta header is `resumption-2026-10-08`.